A retro draft that enumerates every ticket gives a team little to discuss. In Claude Cowork, two additions to the prompt address this. If the draft reads as a bare list, the prompt should ask why each item turned out as it did, which forces a synthesis. If the draft tries to cover everything, the prompt needs a length budget, for example "what's discussable in a 30-minute meeting," so that the topics deserving conversation surface.